**Cloud marketplace customers and linked billing refusals**

A successful link doesn't prove that a customer can be billed. Some Claude organizations that are billed through a cloud marketplace can complete linking, yet each Claude API request billed to them afterward is refused. Claude Platform linked billing (beta) requires the customer's organization to pay Anthropic directly. Since you have no view of that status, the way to find out is a question to the customer: how does your organization pay for Claude API usage? The refusal that such an organization produces is HTTP `403` with the code `user_profile_not_billable`.